In the initiating-coverage skill of Anthropic's financial-services GitHub repository (equity-research plugin), the Task 1 Company Research template assigns a word target to each of its nine sections. Company Overview, Company History and Industry Overview each get 800-1,200 words. Management Team gets 1,000-1,400 words. Products & Services and Competitive Landscape are set at 700-1,000 words each, while Customers & Go-to-Market and Market Opportunity are set at 500-700 words each. Risk Assessment has a target of 600-900 words.